A backend developer at a furniture retailer has a Python helper that calls Claude on Amazon Bedrock and hands back text and content parts separately. Now that her assistant uses tools over several turns, the calling code also needs to know why Claude stopped, and the loose return values are getting awkward.

One dictionary can carry everything. The parts are the pieces of content in Claude's response, the stop reason comes from `response["stopReason"]`, and the text is joined from every part that has a `"text"` key:

```python
def chat(messages, tools=None, system=None, **kwargs):
    # ... existing code that sets response and parts ...

    return {
        "parts": parts,
        "stop_reason": response["stopReason"],
        "text": "\n".join([p["text"] for p in parts if "text" in p])
    }
```

Her loop then stores `result["parts"]` in the history, prints `result["text"]`, and compares `result["stop_reason"]` with `"tool_use"` to decide whether to run tools.